**Q: Sharing is what my team will ask me about first. What tools does Zoom Canvas give Claude for controlling who gets into a file?**

The Zoom Canvas listing on the Claude marketplace shows two groups of sharing tools. Three are collaborator tools:

```
canvas_add_file_collaborators
canvas_list_file_collaborators
canvas_modify_file_collaborator_role
```

Two more concern a file's general access setting:

```
canvas_get_file_general_access_setting
canvas_modify_file_general_access_setting
```

Judging by the names, the first group adds collaborators to a file, lists them and modifies a collaborator's role, while the second gets and modifies the general access setting. In its description, the listing says that Claude, connected to Zoom Canvas, can add collaborators and adjust sharing permissions.